Node.js 18 is the minimum version a machine must have, and any later version also qualifies. Opening remote PDFs, for example documents hosted on arXiv or bioRxiv, additionally calls for an internet connection. These are the stated requirements of PDF Viewer (`pdf-viewer`), the plugin for viewing, annotating and signing PDFs in Anthropic's knowledge-work-plugins repository on GitHub.